# Welcome note for a developer joining a self-hosted Claude Managed Agents project

You have used hosted Claude Managed Agents before, and this project runs the product on our own server instead. Here is what to know in your first week.

**Getting in.** An organization asks for self-hosted Claude Managed Agents through its Anthropic account team. When a Claude Console organization already has access, its members sign in to the Claude Console at https://platform.claude.com and switch to that organization.

**Your SDK knowledge still applies.** Routes, the event stream, and the error format are the ones that the hosted service uses, so one SDK serves both. Compatibility at that level doesn't make every application portable. Before moving one, compare it with three lists: hosted features that the server lacks, features that stay off until someone applies a server setting, and features whose behavior changes.

**Old IDs mean nothing here.** The server keeps a database of its own, and that database begins empty. Neither resources nor past sessions can be imported from the hosted service. Agents, skills, vault credentials, and memory stores get created a second time, and client code gets updated with the IDs that the server assigns.

**Look in the right console.** An agent that you create on the server will never be listed in the Claude Console. Open the console on the server to see it.

**Environments need our workers.** A request to create a cloud environment comes back with a `400` error. Create a `self_hosted` environment instead, and deploy workers for it, which are the processes that poll the server for work. A team that already operates self-hosted sandboxes against the hosted service doesn't need new ones: those same workers can be reconfigured to point at the server.